`~~project tracker` is the placeholder that the Customer Support plugin in `anthropics/knowledge-work-plugins` uses for its project tracker category, standing for whichever tracker the user connects. The included server for the category is Atlassian, written in the plugin's `CONNECTORS.md` as "Atlassian (Jira/Confluence)". Linear and Asana are the products listed as other options. Neither of those two is an included server for the category.